**So if my question to the Zoom plugin points two ways at once, say a custom meeting UI and also custom video, I'm guessing the router just throws an error and gives up?**

It is not meant to. The `zoom-general` routing reference in the partner-built Zoom plugin (anthropics/knowledge-work-plugins) expects that conflicting signals in a developer query do not fail hard. The router instead produces warnings and preserves its guardrails, such as the rule that SDK embed and custom-video requests should not fall back to REST. For your case, the reference's TypeScript example picks `zoom-meeting-sdk-web-component-view` as the primary skill and adds this entry to `warnings`: "meeting UI intent and custom video intent both detected; prefer Meeting SDK Component View unless the user explicitly wants a non-meeting session".